**Q: A server I want to test publishes a Server Card. Can the MCP Inspector CLI use the card so that I don't copy connection details by hand? And can it check my own card?**

It can do both. To reach a Model Context Protocol server through the Server Card it publishes, pass `--server-card <url>`, and the CLI fills in the server's URL and headers:

```bash
mcp-inspector --cli --server-card <url> --method tools/list
```

Checking a card is a separate job, done with `--method server-card/check`. That method takes a card URL, an AI Catalog URL or a domain as its target, and it checks how the Server Card is hosted. Note that `server-card/check` works without connecting to the server, whereas a `--server-card` run like the one above does connect.